**Q: Anything in Anthropic's Finance & Accounting plugin for running the close calendar or for SOX 404?**

Each has a dedicated skill. For the close, the `close-management` skill covers the month-end close checklist, task sequencing, dependencies, status tracking and common close activities by day.

For controls work, the `audit-support` skill covers SOX 404 (Sarbanes-Oxley Section 404) control testing methodology, sample selection, documentation standards and deficiency classification.

Both are among the six skills bundled in the Finance & Accounting plugin, which Anthropic hosts in the GitHub repository anthropics/knowledge-work-plugins. The plugin does not provide audit advice, and its README says that qualified financial professionals should review outputs before they are used in audit documentation.